"Something went wrong" is the only message that a recruiting agency's setup wizard shows when an admin pastes a key to load Claude course records. The developer wants each failure to say what to fix.

The Admin API's Claude Academy enrollments endpoint, `GET /v1/organizations/academy/enrollments`, separates these key problems:

| Error | Cause | Fix |
| --- | --- | --- |
| 400 `this endpoint is not supported for this organization type` | The key's organization isn't a Claude Enterprise organization | Use a key from a Claude Enterprise organization |
| 401 | Not an Enterprise Admin API key, disabled, deleted, or only partly sent | Send the whole of an active Enterprise Admin API key |
| 403 `Missing required scopes. Got: {scopes} Needed: {scopes}` | The key lacks `read:academy` | Create a key with that scope |

For the 401, the wizard can add that Console Admin API keys and Developer API keys don't work, and suggest checking for a truncated paste.